Diego wants to grow his company's Claude apps gateway from two containers to twelve before a large group of developers starts signing in from Claude Code. The Postgres server is small and shared with a reporting tool, and he worries about running out of connections.

Each gateway replica, meaning each running copy of the gateway, opens up to `store.max_connections` Postgres connections. The default is five. The rule is to keep replicas × `store.max_connections` at or below the connections the database has left for the gateway, which is its `max_connections` minus reserved connections and those other clients hold.

At the default, two replicas open up to 10 connections and twelve open up to 60. Diego counts the most replicas that run at once, including extras started during rolling updates, and compares that total with what remains before he scales.